# How to resolve a standard with `find_standard_statement`

The `k12-lesson-differentiation` skill (anthropics/k12-teacher-skills) identifies a lesson's academic standard the same way in every subject: through `find_standard_statement`, a tool of the Learning Commons Knowledge Graph connector. These are the steps it gives Claude.

1. **Pass what is known.** Include `academicSubject` and `jurisdiction`, meaning the U.S. state, whenever they are known.

2. **If the lesson or the teacher names a code, search by it.**

   ```
   find_standard_statement(code=<code>, academicSubject="<subject>")
   ```

   The match is by prefix, so it covers the code and everything beneath it. A leaf such as `3.NF.A.1` brings back that one standard; a parent such as `2.OA` brings back `2.OA` and all `2.OA.*`.

3. **If the code search is empty, switch to keywords.** The probable cause is that the code is formatted differently from the graph's codes. Keyword results include real `code` values, which show the right format for a second code search.

4. **If there is no code, begin with keywords.**

   ```
   find_standard_statement(keywords=["<word or phrase>", "<word or phrase>", …], academicSubject="<subject>")
   ```

   `keywords` takes a list, and a standard matches when any one entry appears in its description. Choose the best match from the returned `standards` array. Its `code` can start a follow-up code search for related standards, for example its parent prefix to retrieve the whole family.

5. **Check for children.** They arrive in the standard's `subStandards` array. Use the parent or a sub-standard, whichever is more relevant to the request.

6. **Keep three things** from the chosen standard: the verbatim statement text, its `code`, and its `caseIdentifierUUID`. Store the last one, because all subsequent calls require it.